**Q: Which dates does the deal-tracker skill in Anthropic's investment-banking plugin ask for when a deal is first set up?**

Six key dates are recorded for each deal. The deal-tracker skill (repository anthropics/financial-services) lists them as the engagement date, CIM distribution, IOI deadline, management meetings, final bid deadline and target close. A CIM is a Confidential Information Memorandum, and an IOI is an indication of interest. These dates are part of Deal Setup, the first step of the skill's workflow, where they sit beside fields such as client, deal size, stage and team. The longer milestone table, with target and actual dates, comes in the second step.